For opening links from Zoom Virtual Agent in an Android app, the Zoom plugin's guidance prefers DOM links or `window.open` handling, combined with explicit native routing. The hard guardrails of the plugin's `virtual-agent/android` skill, in Anthropic's knowledge-work-plugins repository, state this preference and also set the role of the legacy option: `openURL` command handling is a compatibility path only.